**Q: I'm moving a Zoom web Meeting SDK app from Client View to Component View. The password field in the join call is still `passWord`, isn't it?**

No. Client View, the full-page integration, uses `passWord` with a capital W, but Component View, the embeddable one, uses lowercase `password`. The zoom-meeting-sdk-web skill in the partner-built Zoom plugin lists the Component View join options this way:

```javascript
await client.join({
  // Required
  signature: string,
  sdkKey: string,
  meetingNumber: string | number,
  userName: string,

  // Authentication
  password: string,
  zak: string,
  tk: string,

  // Optional
  userEmail: string,
});
```

Four fields are required: `signature`, `sdkKey`, `meetingNumber` (a string or a number) and `userName`. For authentication, `zak` carries the host's ZAK token and `tk` carries a registration token. `userEmail` is optional.